An AI assistant needs to know which Framework an educator means, and what the four approaches to teaching it are, before the two discuss a class. The fluency summary attached to the lesson identifies the AI Fluency Framework, and the video transcripts in the Lesson 1 resources explain the approaches. Sharing both is the preparation for "Mapping Your Teaching Context", an exercise in Claude Academy's course on teaching AI Fluency.